# Design note: three places where access is decided for the Claude Code GitHub Action

The Claude Code GitHub Action brings Claude Code into GitHub workflows. Access questions about it come up at app installation, in the workflow file, and at the start of each run.

**At installation.** The official Claude GitHub App receives read-only access to six areas: Administration, Dependabot alerts, Members, Merge queues, Metadata, and Statuses. It receives read and write access to nine: Actions, Checks, Contents, Discussions, Issues, Pull requests, Repository creation, Repository hooks, and Workflows. The installer cannot trim this list, since GitHub accepts only the complete set. An organization that requires just what the Action uses has one alternative, a custom GitHub App holding Contents, Issues, and Pull requests. Such an app supports the Action only, and both Code Review and web auto-fix depend on the official app regardless.

**In the workflow.** A job that responds to `@claude` comments declares its own permissions:

```yaml
permissions:
  contents: write
  pull-requests: write
  issues: write
  id-token: write
  actions: read
```

Here `id-token: write` is mandatory for the default GitHub App authentication, and `actions: read` gives Claude visibility into CI results on pull requests. An `actions/checkout` step ahead of the Action provides the working copy of the repository.

**At run time.** The Action inspects the actor that triggered the run before Claude starts. One check concerns write access to the repository, and the other concerns whether the actor is human or a bot. Both belong to interactive mode, where Claude waits for a mention, and to automation mode, where it runs a `prompt` input. Failing either check fails the run.